BlueFlame AI used Claude to automate the comparison of hundreds of companies simultaneously, according to Anthropic's case study of the financial services company. The same case study says that, with Claude, BlueFlame enabled small teams to perform institutional-scale analysis that previously required large technical departments. BlueFlame's customers are investment teams with lean staffing.